A developer used to setting `budget_tokens` by hand is working with extended thinking, the manual mode of earlier Claude models. Claude Opus 4.8 divides the control differently. The amount of thinking is the model's decision, and the developer influences it through the effort parameter, which is `high` by default for this model on the Claude API. This arrangement is called adaptive thinking.